Saving messages one at a time and loading them back calls for a different recipe from restoring a whole request with the Anthropic Go SDK. Each saved message, like each saved tool definition, is a value that is itself a union. Decoding it with `UnmarshalJSON` can populate a variant, which then outranks the stored bytes and is sent instead. To keep the raw JSON in charge of a `MessageParam` or `ToolUnionParam`, call only `param.SetJSON` (SDK v1.20.0 or later).

```go
var msg anthropic.MessageParam
param.SetJSON(b, &msg)
```